The apply fails with a 400 error, and a data analyst setting up his first Claude agent on Amazon Bedrock cannot see why. He typed the model's ordinary name, `claude-sonnet-5-5`, into his Terraform file.

For the `model` of an `anthropic_beta_bedrock_agent`, the Anthropic Terraform provider's resource for a Claude Managed Agents agent, Amazon Bedrock takes an inference profile ID. It refuses three other forms with a 400 error: a Claude model name such as `claude-sonnet-5-5`, an ID with no geography prefix such as `anthropic.claude-sonnet-5-5`, and an inference profile ARN. Adding only `anthropic.` or pasting an ARN would fail again. The working form carries a geography prefix, which decides where the model runs:

```terraform
model = { id = "us.anthropic.claude-sonnet-5-5" }
```